**Which tools does the Chatbase MCP server expose for managing agents? Exact names, please.**

The Chatbase MCP server, Chatbase's official connector for Claude, lists these agent tools:

```
chatbase_list_agents
chatbase_get_agent
chatbase_create_agent
chatbase_clone_agent
chatbase_update_agent
chatbase_update_agent_styles
chatbase_update_agent_auto_retrain
chatbase_delete_agent
chatbase_get_agent_analytics
```

Agents here are the AI support agents in your Chatbase workspace. Going by their names, the tools cover listing and fetching agents, creating and cloning them, updating them (including styles and auto-retrain), deleting them and reading their analytics. Delete is off by default on this server, and you choose permissions per resource.